A product operations analyst is writing an internal guide and needs to tell colleagues which kinds of new records Claude can add to their planning system. For the Dragonboat plugin in the Claude marketplace, the answer is in the tool list on its page. Six of the tools begin with `create`:

```
create_capability
create_customer_request
create_entity_comment
create_objective
create_portfolio_item
create_solution_request
```

By their names, they cover capabilities, customer requests, comments on entities, objectives, portfolio items and solution requests. Customer requests and solution requests each have their own tool. The plugin's other tools are get, link, promote and search tools, so these six are the complete set named for creating. The analyst's guide should also note that the plugin requires a Dragonboat account with MCP enabled.